**Q: Can I try out my new Agent Skill in the same Claude conversation where we wrote it?**

Use a fresh Claude instance with the Skill loaded instead, and give it related use cases. Watch three things: whether it finds the right information, whether it applies the rules correctly, and whether it handles the task successfully.

If the fresh instance struggles or misses something, return to the instance that authored the Skill and be specific about what happened:

```text
When Claude used this Skill, it forgot to filter by date for Q4. Should we add a section about date filtering patterns?
```

That message names the exact miss and proposes a change to consider.